`too_many_unlisted_tag_values` is an HTTP 400 project tag error in the Claude API's beta. It concerns a tag key that accepts any value and has reached its limit of different values that are not on its list. There are three remedies: use a value the key has had before, use another tag key, or have an owner switch the key to a list in claude.ai's settings and add the value to that list.

```
error_code: "too_many_unlisted_tag_values"
details: BetaTooManyUnlistedTagValuesErrorDetails
```